Administering a school or team library on Padlet involves several settings: membership and invitations, permissions for each role, single sign-on (SSO) configuration with OAuth providers and SAML, the email domains that are approved, content safety, and the attachment types that are allowed. Library admins can manage these from a conversation with Claude through the Padlet connector listed in the Claude marketplace.